**Q: Go developer. After a model switch away from Claude Fable 5.2, how can I log which thinking blocks got discarded?**

Send the `thinking-binding-controls-2026-08-01` beta header. On a switch, the API drops the thinking blocks that the new model can't read, and the request succeeds with no error. With the header, the response lists each dropped block, and in Go the field is `InputTransformations`.

The name varies by language:

| Where | Field |
| --- | --- |
| API response | `input_transformations` |
| Java, PHP | `inputTransformations` |
| C#, Go | `InputTransformations` |

For example, a conversation that goes from Claude Fable 5.2 back to Claude Fable 5.1 lists the dropped Claude Fable 5.2 blocks there. The dropped blocks aren't billed.